A travel startup needs Claude to open ferry operators' websites, read timetables and fill in booking forms. The engineer assumed this meant giving Claude a whole desktop, with screenshots and mouse control, and began setting up the computer use tool, which provides exactly that.

Every step of this job happens inside webpages, so Claude Platform's browser use tool is the closer fit. With the browser use tool, Claude can navigate webpages, read them and interact with them, and the browser environment is the developer's own.

The test is where the task lives. Work that never leaves the browser, like these ferry bookings, points to the browser use tool. The computer use tool, declared as `computer_toolset_20260801`, is built for autonomous interaction with a desktop environment, which would matter if the workflow also involved a desktop ticketing program.